**Trying a toggle "just to see what happens"**

At a customs-paperwork assistant, a developer plans a Friday experiment: switch off the app's oldest permission for ten minutes, watch which freight clients are affected, then turn it on again.

The last step can't happen. The app uses Linked billing, the beta Claude Platform OAuth feature through which customers pay for Claude usage from their own Claude organization, and the permission is the deprecated scope `org:billing_attribution`. Removing it on the OAuth app's **Permissions** tab in the Claude Console is final, and the app never gets the scope back.

The clients to think about are those who approved only that scope. They have no tokens and are billed as the operator service account. To give them tokens, turn on `billing:attribution` and **Offline access**, confirm that the app has a default workspace, and have each one approve again with `billing:attribution offline_access`.